`internalization.csv`, in `k12-lesson-prep/rubrics/`, is the rubric for lesson-prep outputs in the evals of anthropics/k12-teacher-skills. It scores the prep conversation and the teacher-only prep note. A different folder, `k12-check-for-understanding/rubrics/`, holds a rubric named `math.csv` for check-for-understanding outputs, and that file scores item quality, misconception-based distractors and the teacher guide.